**Comparing three analysis skills in the BlackRock Advisor Center plugin**

Three skills in the BlackRock Advisor Center plugin for Claude examine a portfolio: `portfolio-review`, `tax-and-capital-gains-analysis` and `portfolio-observations-and-opportunities`. The table sets out what the marketplace listing says about each.

| Skill | What it works on | What it covers |
|---|---|---|
| `portfolio-review` | A saved portfolio, household or model | Four inline sections, with content such as a portfolio snapshot, stress scenarios, opportunities and fund health |
| `tax-and-capital-gains-analysis` | A saved portfolio, household or model | One inline section on capital gains distribution exposure, including estimate status and distribution cut-offs |
| `portfolio-observations-and-opportunities` | Returned portfolio opportunity checks | Those checks, fund-health details, Funds to Explore and approved follow-up links |

The first two skills have much in common. Both accept the same three kinds of saved subject, both rely on Advisor Center analytics, and both render their results inline in the chat. They differ in breadth. A review is spread over four sections and touches several topics, while the tax skill concentrates on capital gains distribution exposure and presents it in a single section.

Opportunities and fund health appear in the descriptions of both `portfolio-review` and `portfolio-observations-and-opportunities`. In the review they are part of a wider four-section result. In the observations skill they are the main subject, and that skill is the one listed for targeted requests such as showing opportunities or explaining why a fund is flagged.